**Is "record the messages" and "how much gets recorded" one setting in Anthropic SDK tracing, or two?**

Two, and both sit under `traces` in the SDK's OpenTelemetry options. `traces.content_mode` decides whether prompts and responses go into spans at all. Its default, `metadata_only`, leaves them out, and the value `content` includes them. `traces.max_content_bytes` sets the content limit of each span and defaults to 0.75 MB.

Each has its own environment variable: `ANTHROPIC_OPEN_TELEMETRY_TRACES_CONTENT_MODE=content` for the mode and `ANTHROPIC_OPEN_TELEMETRY_TRACES_MAX_CONTENT_BYTES` for the limit. TypeScript, Java and PHP spell the options `traces.contentMode` and `traces.maxContentBytes`, while C# uses `Traces.ContentMode` and `Traces.MaxContentBytes`. Watch out when mixing code and environment: if the client receives the `open_telemetry` option in code, any nested key you omit takes its default even when its variable is set.